A medical writer sees that his merged protocol file exists, yet a warning came with it. He is unsure whether the document can be trusted as whole.

Step 5 of the clinical-trial-protocol skill in the anthropics/healthcare GitHub repository reads the file after joining the parts. If concatenation succeeds but this verification finds issues, the instructions tell Claude to display the following:

```
Warning: Protocol concatenation completed but verification found issues.

The file waypoints/protocol_complete.md was created but may be incomplete.
Please manually verify that all 12 sections are present.

Issues detected: [list issues]
```

The warning means that the file was written and may be missing content. The writer reads the listed issues, opens `waypoints/protocol_complete.md`, and checks by hand for each section from `# 1. STATEMENT OF COMPLIANCE` to `# 12. REFERENCES`.